Four hundred subtitle files pass through a film club's GitHub Actions job, one Claude API request each. Worried that the login will go stale midway, the developer sketches a timer that tracks expiry and logs in again by hand.

The Anthropic SDK already manages this under Workload Identity Federation (WIF), the mechanism that trades GitHub's identity token (a JWT) for a short-lived Anthropic access token. A client built with no credentials, such as `anthropic.Anthropic()` in Python, performs the exchange when the first request goes out. It caches the resulting access token and renews it automatically ahead of expiry.

One duty stays with the developer. At each refresh the SDK reads the file named by `ANTHROPIC_IDENTITY_TOKEN_FILE` again, and a GitHub-issued token lasts roughly 5 minutes. If the job outlives the Anthropic token, the step that fetches the JWT must be rerun periodically so the file stays current.